**Four ways a tool list changes, and what preserved thinking makes of each**

A Claude `thinking` block is bound by its `signature` to the conversation that preceded it, and replaying it after an edit fails the prefix check. An agent's tools can change through several routes, and the rules differ among them.

The first route is the application's router. A tool set chosen per model looks stable from inside each model's configuration, yet it breaks preserved thinking when one model prefix-checks blocks that another produced.

The second is an MCP server behind the MCP connector, whose list can differ from one request to the next. Whether this is an edit depends on the model: it is for Claude Fable 5.2 blocks, and it is not for Claude Fable 5.1 or Claude Opus 5.5 blocks. With any model that has preserved thinking, the application should test the integration or, where supported, pin the server's tool list.

The third is an inline definition. Beta `inline-tools-2026-09-15` lets a request define a tool inside a message, an append-only form that leaves earlier content untouched. It is documented for four platforms: the Claude API, Claude Platform on AWS, Claude Models on Google Cloud (Anthropic managed) and Microsoft Foundry.

The fourth is a by-reference change under beta `mid-conversation-tool-changes-2026-07-01`, which has the wider reach. It is documented for those same four platforms and also for Claude in Amazon Bedrock (`bedrock-mantle`) and Google Cloud Vertex AI. On these last two, inline definitions are not documented, so by-reference changes are the documented option of the pair.